# How to approve an MCP tunnel release for a private registry

Teams that deploy the Claude Enterprise MCP tunnel stack from a private registry copy a release there once it has passed verification. You need cosign 3 or later and a bash or zsh shell.

**1. Collect the values.** Get the chart version and the three `sha256:` digests (chart, gateway, client) from the MCP tunnel releases page. Digests read from the public registry may point to an older release, whose signature is equally valid.

**2. Confirm the signing identity.** The script below accepts the OIDC issuer `https://token.actions.githubusercontent.com` and an identity pattern for `publish.yml` on `refs/heads/main`. Should the signing identity change, the releases page supplies the new value for `--certificate-identity-regexp`.

**3. Substitute the digests and run the check.**

```bash
(
  set -- \
    --certificate-identity-regexp '^https://github\.com/anthropics/(mcp-gateway|tunnel)/\.github/workflows/publish\.yml@refs/heads/main$' \
    --certificate-oidc-issuer https://token.actions.githubusercontent.com
  for REF in \
    us-docker.pkg.dev/anthropic-public-registry/charts/tunnel@<chart-digest> \
    us-docker.pkg.dev/anthropic-public-registry/images/tunnel-gateway@<gateway-digest> \
    us-docker.pkg.dev/anthropic-public-registry/images/tunnel-client@<client-digest>
  do
    cosign verify "$@" "$REF" > /dev/null &&
      cosign verify-attestation --type slsaprovenance1 "$@" "$REF" > /dev/null &&
      echo "Verified $REF" || exit 1
  done
)
```

For the chart and each image, `cosign verify` tests the signature and `cosign verify-attestation --type slsaprovenance1` tests the provenance.

**4. Count the `Verified` lines.** Because the loop exits on the first failed check, the output also shows how far it got. One line means that the chart passed and `tunnel-gateway` failed, with `tunnel-client` never examined. Any count below three rules out deployment.

**5. Copy and deploy.** With three lines, copy the release to the private registry and deploy by these digests. The version and digests from step 1 replace the placeholders in later install commands too.